**The Core Maintainers voted down my MCP proposal. I assume the idea is dead for good now?**

It isn't. A Model Context Protocol (MCP) Specification Enhancement Proposal (SEP) is marked `rejected` when more than half of the Core Maintainers vote against it, and that stops the proposal in its current form. Two routes remain open. The rejected SEP may be revised against the recorded feedback and resubmitted for review, or it may be answered with a competing SEP.

The feedback to work from is on record: the SEP's sponsor writes the tally, decision, rationale and follow-up on the pull request and in the SEP review queue.